**From screen to field: a lookup guide for hillclimb eval reports**

The `report.html` of a hillclimb eval is drawn by a renderer from `state.json` (schema `hillclimb/v2`). A *variant* is one version of the system under test, and a *metric* is something each example is graded on. Each visible element below traces back to one field.

| What you see | Field behind it | Meaning |
|---|---|---|
| A score printed as % (n/N) | `Metric.kind: "binary"` | Default `scale` is 1. |
| A score printed as mean±sd | `Metric.kind: "float"` | Default `scale` is 10. |
| A "mixed" chip | `Variant.model` | The variant's rows hold more than one distinct `row.model` value. The field is typed `string \| string[]`. |
| "WARNING N not scored" | `Variant.errors` | Some attempts failed or were cut short. |
| A WARNING badge with a tooltip | `Variant.suspicious` | The variant was flagged with `{ note: string }`. |
| A heat-tinted or neutral cell | `Variant.paired` | Tinting depends on `.significant`. |

Two rows need more detail. `Variant.errors` has the shape `{ total, by_class, truncated }`, with `by_class` giving a count per error class. It gathers the failed attempts in `errors.jsonl` together with rows marked `status:truncated`. None of those attempts contribute to the variant's means, so a mean beside this badge describes only what was scored.

`Variant.paired` is nested by split first and metric id second, and each leaf is a `PairedDelta`, a case-by-case comparison against the baseline. When `.significant` is false, the difference is within noise and the cell gets no tint. The underlying numbers remain in `paired` so that someone can audit them later.